A growth lead runs a weekly report on what share of visitors begin signing up. One week a tracking outage records no page views at all, and the whole report crashes on the percentage calculation.

The cause is division by zero. The `sql-queries` skill in Anthropic's Data Analyst plugin recommends two remedies to Claude: wrap the denominator as `NULLIF(denominator, 0)`, or use the dialect's own safe division. `NULLIF` replaces a zero denominator with NULL, so the query no longer divides by zero. The skill's funnel analysis pattern applies it to this same view-to-signup ratio:

```sql
ROUND(100.0 * SUM(step_2_start) / NULLIF(SUM(step_1_view), 0), 1) as view_to_start_pct
```

If the growth lead's warehouse is BigQuery, `SAFE_DIVIDE` is available as well. That function exists only in BigQuery, so it cannot be carried over to another dialect.